**Four mistaken beliefs about Claude's fallback credit, corrected**

Fallback credit is a beta feature of the Claude Messages API, turned on with the `fallback-credit-2026-07-01` beta. It lowers the price of retrying a refused request on another model.

*"A conversation cached once is cached for every model."* Prompt caches are kept per model. When a second model receives the retry, the conversation gets written into that model's own cache, and writing is more expensive than reading. Removing that second caching charge is the reason the feature exists.

*"The token makes the retry free."* The discount is narrower. The tokens that the first model read from its cache are charged at the cache read price on the retry. You still pay the normal amount for the refused request and for all other tokens in the retry.

*"The saving is a fixed amount."* It depends on the fallback model. In one illustration, 100,000 cached tokens go to a model with an input price of $5 USD per million tokens, and caching them again costs $0.05 USD with the token against $0.625 USD without it. Cache read prices vary by model, so those numbers describe only that case.

*"Every application has to pass the token itself."* Server-side fallback and client-side fallback both apply the credit for you, and they are the right choice when you need no custom logic. Handling the token yourself fits a hand-written refusal retry, long cached conversations or system prompts, or a second model that should continue an answer instead of restarting. Requests that use Resumable Messages get the same credit from the resumption token when they retry on another model. Managed Agents has no fallback credit, because the feature is limited to the Messages API, and a refused turn there needs different handling.